Before connecting any investing service to Claude, a freelance translator wants to know what trading will cost her. She trades options now and then and watches fees closely. The Claude marketplace listing for Public Holdings, the connector that brings a Public investment portfolio into Claude, makes two claims about cost. According to the listing, there are no commissions. It also says that users can earn rebates on every stock and ETF options contract they trade. The rebate claim is tied to a specific kind of product: options contracts on stocks and on ETFs (exchange-traded funds). For the translator, that means her options contracts on stocks or ETFs are the trades that the stated rebate covers. Both points are the listing's own claims.